**I figured any env var works from any settings file, so I put `CLAUDE_CODE_ENABLE_TELEMETRY` and our OTLP endpoint in the project settings. Nothing is exporting. Why?**

That assumption doesn't hold for telemetry. Claude Code ignores `CLAUDE_CODE_ENABLE_TELEMETRY` in project and local settings, and does the same for OpenTelemetry variables that turn export on, choose where it goes, or capture content. The only exception is off values. Move those variables to your shell, your user settings (`~/.claude/settings.json`), or managed settings.

Some telemetry variables can stay in the project. `OTEL_RESOURCE_ATTRIBUTES` still applies from project and local settings, and so do the variables for export interval, timeout, and compression, such as `OTEL_METRIC_EXPORT_INTERVAL`.